A grant-writing agent for nonprofits lives in a sandbox, where a credentials file holds each organization's OAuth access token from Linked billing (Claude Platform OAuth, beta). Its developer is about to add a timer that restarts the agent just before expiry so that it picks up the replacement token.

The Anthropic SDK already looks for it. In the last 2 minutes before the `expires_at` value in the file, the SDK reads the file again. The Java SDK has a narrower window and rereads in the last 30 seconds. Rereading only finds what is on disk: the developer's back end still refreshes the token and sends it to sandbox code that writes the file, and that token needs more than 30 seconds left before its `expires_at`.